Scopes, agent policy and `aud_tenant` are what an authorization server operator arranges with each new customer of Claude Managed Agents workload authorization grants (short-lived agent JWTs, beta, by request). Tell the customer which scopes to request. Offer a way for them to decide what their agents may do, either one policy for all agents or access narrowed by workspace or agent ID. Where customers can hold several accounts, hand out an identifier per account, such as `acme-prod`, which the customer sets as `aud_tenant`.